A mobile developer often gives loose instructions such as "add login" and wishes his coding assistant would check what he meant before drafting a plan. He also maintains a small tool server whose replies carry structured data, and he wants that data supported.

Claude Code 2.0.21 touched both concerns. The release added an interactive question tool to Anthropic's terminal coding tool, and it announced that Claude would now ask questions more often in plan mode. For a vague request like his, planning in plan mode is where he can expect more questions.

His server is covered by a third change in the same release: support for this MCP field in tool responses.

```
structuredContent
```

An MCP server that returns `structuredContent` in its tool responses is supported from Claude Code 2.0.21.